Medium is the concern level given to two indicators in the enterprise risk tier assessment for Agent Skills. One is filesystem access scope: paths outside the Skill directory, broad glob patterns, or path traversal with `../`, any of which might access unintended data. The other is tool calls: instructions directing Claude to use bash, file operations or other tools. For tool calls, the reviewer's job is to check what operations are performed.